# Choosing a classic Zoom scope for phone numbers, hardware or audio conference data

This guide follows the classic OAuth scopes reference in the Zoom plugin for Claude (`partner-built/zoom-plugin` in anthropics/knowledge-work-plugins). A scope is a named permission for a Zoom app, and the reference pairs most scopes with the APIs associated with them.

**The app manages a sub account's phone number detail in "Number Management".** The matching scope is `number_management_numbers:write:master`. The reference describes what it permits but names no associated APIs, so it cannot be matched to a specific API call from that list.

**The app calls Zoom Phone number APIs for sub accounts.** Look at `phone:master`, described as "View and manage all sub accounts' Zoom Phone information". Its number APIs include:

- List phone numbers, Update a phone number and Assign phone numbers
- Add BYOC phone numbers and Add peering phone numbers
- List BYOC SIP trunks and List ported numbers

**The app handles desk phones, common areas or rooms.** These also appear under `phone:master`. The scope is associated with "Update a device", "Delete a device", "Reboot a desk phone" and "List firmware update rules". It also covers "Generate activation codes for common areas" and "Add a Zoom Room to a Zoom Phone".

**The app needs audio conference information.** That belongs to the PAC family, which has three classic scopes and one API between them, "List a user's PAC accounts". Pick by whose data is involved:

- `pac:read` is described as "View your audio conference info".
- `pac:read:admin` is described as "View all users' audio conference info".
- `pac:master` carries no description in the reference and is tied to the same API.